**Sections of "AI Fluency for Scientists (beta)"**

Claude Academy's "AI Fluency for Scientists (beta)" is organized into six sections:

1. Lay the groundwork
2. Give AI the context and goals it needs
3. Build good habits for working with AI
4. Learn to work agentically
5. Find the edge of Claude's evolving capabilities
6. Set benchmarks for the progress that matters to you